To stop a running Claude Managed Agents agent from the terminal, press Esc, which corresponds to the `user.interrupt` event. To give it new instructions, type them, break lines with Ctrl+J or Alt+Enter as needed, and finish with Enter, which submits the text as a `user.message` event. These key bindings belong to the terminal view of the ant CLI's `ant beta:sessions connect` command, available in version 1.32.0 and later.